**Odd one: in Claude Code on Desktop I picked one of my subagents with `@` before sending anything, and now the entire session acts like that agent. I thought mentions lasted for a single task?**

Ordinarily an @-mention does tell Claude to run the subagent for one task, but you hit a special case. In a local Desktop session, typing `@` and selecting a user-level subagent before your first message makes the whole session run with that subagent's system prompt and tool restrictions.

Three conditions describe the case: the session is a local Desktop one, the subagent is user-level (the kind kept in `~/.claude/agents/`), and you select it before the first message has been sent.